The Claude Code core team principles are three non-negotiable "must dos" that Fiona Fung listed at Code w/ Claude SF 2026. The first is to relentlessly dogfood the product, meaning that every team member, including cross-functional partners, uses Claude Code and also Claude Cowork. The second is to keep the team as flat as possible. The third is not to hesitate to kill processes that no longer work, and team members have explicit permission to question and kill old ones.